A string that starts with `wrkspc_` and continues with an alphanumeric identifier can be looked up in two places: the Claude Console, or the **Workspaces** entry on the AWS Console service page. That entry appears in the sidebar with **Home**, **API keys**, and **Quickstart** once your Anthropic organization is set up, which is also when the AWS Console prompts for workspace creation. The string is your Claude Platform on AWS workspace ID.